**Where does the service live? Choosing a tool type in Claude Managed Agents**

Start with reachability. A service that can only be contacted from within your own network calls for a custom tool in Claude Managed Agents. A service that answers on the public internet and accepts a bearer token is a different case: as a rule of thumb, it can be connected through an MCP toolset, the pattern in which the agent calls an external Model Context Protocol server without a round-trip through your application.